**Q: I've managed a few beta resources in Terraform. My understanding is that `anthropic_beta_claude_tag_bundle_target` sends its own beta header value, so I don't need to list it myself. Correct?**

Correct. This data source in the Anthropic Terraform provider (`anthropics/anthropic`) always sends `experimental-claude-tag-2026-10-21` in the `anthropic-beta` header, whether or not you configure anything.

Its only optional argument is `betas`, a List of String. Values listed there are sent in the `anthropic-beta` header in addition to `experimental-claude-tag-2026-10-21` and in addition to the provider's own `betas`. The argument adds to those values rather than replacing them, so the header draws on three places: the value that is always sent, the provider's `betas`, and the data source's `betas`.